Cheaper settings look tempting for a board-game rules explainer, yet its two developers have no reliable way to score answers. They also disagree about whether to test their own list of ideas or let an automated search hunt for savings.

The eval comes first for any tradeoff lever, meaning a change that exchanges cost for intelligence. The Claude API cost-optimization workflow includes a minimal eval recipe in Step 3, its validation step, and `/claude-api build-eval` produces a fuller one.

After that, each developer's preference has a route. Step 3 measures the shortlist the team already ranked, one change at a time against the eval, keeping or reverting each. Alternatively, `/claude-api hillclimb` with the goal "Cut cost per request" runs its own search. The report names the eval prerequisite in its final section on next steps and approvals.